`/ai-governance-legal:matter-workspace close <slug>` archives a client matter in the AI Governance plugin from Anthropic's claude-for-legal repository. The matter-workspace skill instructs Claude to confirm that the folder `matters/<slug>/` exists, then to append a "Closed" entry with today's date to `matters/<slug>/history.md`, the matter's event log. The folder is next moved to `matters/_archived/<slug>/`. One step is conditional: if the matter being closed was the active matter, the `Active matter:` line in the practice-level CLAUDE.md is set to `none — practice-level context only`.